The `cold-start-interview` skill of the employment-legal plugin, part of Anthropic's claude-for-legal repository, advises users to connect a research tool before their first review. Without one, Claude flags every citation as unverified. With one, it verifies citations against a current database. In Cowork, the tool is connected under Settings → Connectors. In Claude Code, the user authorizes it when a skill prompts for it.